A data engineer keeps nightly exports in Amazon S3 and wants Claude to work with them through Claude Tag. His AWS access key can't simply be sent as a token, because the service expects signed requests.

A Claude Tag custom connector, which connects a service that isn't in the **Add a connector** list, has a credential type for this case: **AWS SigV4**. It is for AWS service APIs on `amazonaws.com` endpoints that require Signature Version 4 signing.

He selects **AWS SigV4** under **Credential type** and enters the endpoint host, for example `s3.us-east-1.amazonaws.com`, under **Allowed websites**. The type can't sign requests to an API Gateway custom domain or to a non-AWS API that uses Signature Version 4.